**Who can issue a key for usage and cost data in Claude for Government**

Three kinds of people were allowed to create this credential after Claude for Government release 2026.11.12.1: an organization's Owners, its Primary Owners, and a tenant administrator who is acting as an Owner there. Someone who needs a script to read an organization's usage and cost figures asks one of them. The credential is an Admin API key with access to **Usage and cost reports**.